**Q: With MCP autocomplete, does the server push better suggestions as the user keeps typing, or do I ask again?**

You ask again. The completion message flow in the Model Context Protocol (MCP) 2026-07-28 specification is a series of request and response pairs started by the client. When the user types an argument, the client sends `completion/complete` and the server replies with completion suggestions. As typing continues, the client sends another `completion/complete`, and the server replies with refined suggestions. Because fast typing can produce many such requests, clients SHOULD debounce them.